Getting a go or no-go verdict into the release channel while the deploy window is still open can be automated with Claude Code. The verdict rests on smoke checks run against the fresh build and on a scan of error logs for regressions. The work starts when the CD pipeline, having finished a production deploy, calls an endpoint. That endpoint belongs to a cloud scheduled task with an API trigger; such tasks are in research preview.